**Skills, tools and predefined agents in the `anthropic_beta_agent` data source**

The Anthropic Terraform provider (`anthropics/terraform-provider-anthropic`) manages an Anthropic organization and its Claude Managed Agents resources as code. It is in public beta, and breaking changes may require updates to a configuration. Its `anthropic_beta_agent` data source retrieves a Managed Agents `agent` by the required `agent_id` and reports the agent through read-only attributes. Three of those attribute groups describe what the agent has to work with.

The first is `skills`, a list with two nested variants named `anthropic` and `custom`. The two variants have an identical shape. Whether a configuration reads `skills.anthropic` or `skills.custom`, it finds a `skill_id` and a `version`, and both are Strings.

The second is `tools`, also a list, which has three nested variants rather than two: `agent_toolset_20260401`, `custom` and `mcp_toolset`. The name `custom` therefore appears under both lists, so `skills.custom` and `tools.custom` are separate paths in the schema.

The third group lies deeper, in the multiagent orchestration configuration. The list at `multiagent.multiagent_20261001.workflows.enabled.predefined_agents` holds predefined agents, which are saved agents that a workflow run's plan can use. Each one is resolved to a specific version, and each entry carries two read-only attributes, `id` (String) and `version` (Number).

The word `version` thus has two types in this data source. On a skill it is a String, and on a predefined agent it is a Number.